**Q: I'm filling in the front page of an initiation report with Anthropic's initiating-coverage skill. How are the analysts credited, and what text does the gray bar carry?**

The skill's report template, in the equity-research plugin of the anthropics/financial-services repository, puts a research analysts block at the top left of Page 1. Each analyst gets a name, credentials such as Ph.D., CFA or M.D., an email address and a phone number:

```
[Name], [Credentials (Ph.D., CFA, M.D., etc.)]
[Email] | [Phone]

[Name 2], [Credentials]
[Email] | [Phone]
```

The gray header bar opens the main content of the page. It gives the stock's rating followed by fixed wording:

```
[OUTPERFORM / NEUTRAL / etc.] RECOMMENDATION / COMPANY UPDATE
```

For a stock rated NEUTRAL, the bar would therefore read "NEUTRAL RECOMMENDATION / COMPANY UPDATE".